The task primitive in Model Context Protocol (MCP) proposal SEP-1686, created 2025-10-20, was designed to augment any request rather than tool calls alone. Generalizing it this way gave deferred result retrieval, meaning fetching a result some time after the request was made, one consistent pattern across all MCP request types. The proposal also valued it as a foundation extensible to future protocol messages and to features such as subtasks. SEP-1686 is a historical record, and the draft specification moves tasks into the `io.modelcontextprotocol/tasks` extension (SEP-2663).